**Q: I always understood that Claude Desktop on third-party (3P) falls back to whatever Claude CLI binary is already installed if a download fails. One machine has an old binary and still won't start tasks. Why?**

The fallback has a minimum version. In Claude Desktop 19.28495.1 or later, conversations and tasks run on an earlier Claude CLI binary (the agent helper) only if it is Claude Code 2.1.308 or later. A successful download in Claude Desktop 3.1623.4 or later puts such a version on the device.

With only an older version present, conversations and tasks fail to start just as they do with none, showing messages such as **Couldn't download Claude Code**. That machine needs a successful download from `downloads.claude.ai`.